**Q: Can't I leave prompt cleanup until the tuning is finished? Extra advice in my Claude app's prompt seems harmless in the meantime.**

It has a cost while it sits there. Over the rounds of eval hill-climbing (run the eval, read failures, edit, rerun), prompts build up a sediment of vague, unfalsifiable advice. That text costs tokens, and it dilutes the instructions that matter. The fix is a de-fluff pass, a review that removes this kind of advice, and it belongs in every round of the loop instead of once at the end. Without the per-round pass, the vague lines keep accumulating on top of the ones left by earlier rounds.